**How strict do I need to be about keeping requests the same when comparing effort levels on Claude? Is "roughly equivalent" fine?**

Roughly isn't enough. Make the requests byte-identical, with `output_config.effort` as the single field that differs, and keep one model for the entire sweep. The only diff between two runs should look like this:

```json
{"output_config": {"effort": "low"}}
```

```json
{"output_config": {"effort": "medium"}}
```

System prompt, tools, messages, `thinking` and `max_tokens` all stay fixed. Effort is a tradeoff lever on the Claude API, tested one change at a time, and a second difference leaves you unable to attribute a shift in cost or pass rate to effort. This applies to models that expose the effort parameter, at levels valid for the `thinking` setting you send.